**What does Cox Communications' president see as the hard problem he'd like AI to help with next?**

Growth. Asked by Anthropic what he was most excited to build next, Mark Greatrex, president of Cox Communications, said in the Q&A published June 25, 2026 that one of the toughest challenges is finding new sources of profitable growth. He spoke of it as a hope for the future: if Cox can restart growth in its core business, "that would be huge." The parts of the core business that he named were residential broadband, wireless and video, and commercial services. He added that the revenue side is the one he wants to crack.